Cost basis questions in TRES Finance fall into three kinds. Tracing the movement of cost basis between an opening and a closing figure is the job of Cost Basis Roll Forward (`COST_BASIS_ROLL_FORWARD`). Looking at single tax lots and the unrealized gains on them is the job of Cost Basis Stack Per Wallet (`COST_BASIS_STACK_PER_ACCOUNT`). Seeing the way acquisitions build up the stack is the job of Cost Basis Inventory (`COST_BASIS_INVENTORY`). The pairing of need and report is set out in tres-report-advisor, a skill of the TRES Finance plugin for Claude Code.